**A server that never starts**

An engineer is building a helper that summarizes maintenance tickets for apartment buildings. He starts self-hosted Claude Managed Agents on a development machine with Docker Compose and waits, but the server never comes up. His first thought is to keep restarting everything.

The place to look is a step that runs before the server. The Compose stack includes a one-time container named `migrate`, which creates the tables in the stack's PostgreSQL database. That container must exit with status `0` before the server starts, so a migration that fails or hasn't finished holds the server back.

He reads that container's log from the terminal that he uses for Compose commands:

```bash
docker compose logs migrate
```

Because `migrate` is a one-time job, seeing it exit is expected. What he checks is whether it finished with status `0`.